A single empty slot is enough for a multi-slot Canva template to render placeholder landscape images, which is why an inventory of assets, slot by slot, is mandatory and cannot be skipped. Template choice has its own safeguard: when the owner is a Canva Pro/Teams user, Claude asks for confirmation instead of picking one automatically. These two requirements are approval gates in canva-creator, a skill from Anthropic's small-business plugin.